Marcus runs online events for a trade association and has asked a contractor to build a page showing past Zoom webinars, their details, their attendees and what was shared or recorded. The contractor asks which permissions the app should request.

The answer appears in the granular scopes reference of the partner-built Zoom plugin in Anthropic's knowledge-work-plugins repository, which lists the OAuth scope (permission string) for each Zoom API endpoint. For dashboard webinar calls, List webinars uses `dashboard:read:list_webinars`, Get webinar details uses `dashboard:read:webinar`, Get webinar participants uses `dashboard:read:list_webinar_participants`, and Get webinar sharing/recording details uses `dashboard:read:webinar_sharing`.

Each scope carries either the `:admin` or the `:master` suffix, for example `dashboard:read:webinar:master`. One naming detail can mislead: the endpoint is called Get webinar participants, yet its scope name contains `list_webinar_participants`.